**Someone told me skills and file uploads only work in the Claude Office add-ins if you have a Claude account. We're on a third-party platform. True?**

Both work for you, with one limit. Through Amazon Bedrock, Google Cloud Vertex AI, Microsoft Foundry, or an LLM gateway, the add-ins support three kinds of skills: the built-in ones, those your admin provides, and those users upload.

File uploads are supported as well. The catch is that uploaded files aren't available to code execution on a third-party platform, so even on a path where code execution is offered, it can't use a file you attached. The same behavior applies to members of an organization that manages the add-in from the Enterprise Admin Console.